The smb-onboard interview, part of setup in Anthropic's Small Business plugin, must be conducted one question at a time under the skill's happy-path pass criteria. The example transcript contains five questions. Claude asks for a one-liner on what the business does, how many people work there including the owner, the top three headaches, which tools are already used day-to-day, and how often to check in: daily, weekly or only when asked.